`integration_id` is the string that identifies a GitHub integration in the Compliance API activity feed (`GET /v1/compliance/activities`). It is a tagged ID, with values that look like "claude_sync_source_01HX...". The field is present on three activity types, which are `claude_github_integration_created`, `claude_github_integration_deleted` and `claude_github_integration_updated`, and it is not optional on any of them.